An integration that generates, lists, downloads or deletes billing invoice reports for Zoom sub accounts is working with APIs tied to one classic OAuth scope. The same holds for "List billing invoices", "Get invoice details", "Download an invoice file", "Download an invoice file (v2)", "Get billing information", "Update billing information" and "List upcoming renewal accounts". The classic scopes reference in the Zoom plugin of anthropics/knowledge-work-plugins places every one of them under `billing:master`.